Running shell commands and reading files may be all that a Claude Managed Agents job requires. To grant just those two of the eight prebuilt tools, turn the default off and list the wanted tools by name. Place this entry in the `tools` array:

```json
{
  "type": "agent_toolset_20260401",
  "default_config": { "enabled": false, "permission_policy": { "type": "auto" } },
  "configs": [
    { "name": "bash", "enabled": true },
    { "name": "read", "enabled": true }
  ]
}
```

The off switch and the `auto` permission policy are in `default_config`, and the per-tool opt-ins are in `configs`.